A Grafana Cloud user who wants Claude to look at their metrics, logs, traces, or profiles needs a direct link between Claude and their stack. The same link is useful for investigating incidents and for acting on dashboards and alerts. In the Claude marketplace, the listing that offers this direct connection is the plugin named Grafana Cloud.